# Scenario: replacing an attached spreadsheet mid-session

An analyst's Go service has a Claude Managed Agents session open. Earlier, the service attached `q3.csv` and kept the returned resource in a variable named `oldResource`. A corrected file then arrives and is uploaded, producing `newFile`. With the Anthropic Go SDK, the open session can take the new file through the beta `client.Beta.Sessions.Resources` calls.

The service first attaches the corrected upload by its file ID:

```go
added, err := client.Beta.Sessions.Resources.Add(ctx, session.ID, anthropic.BetaSessionResourceAddParams{
    BetaManagedAgentsFileResourceParams: anthropic.BetaManagedAgentsFileResourceParams{
        FileID: newFile.ID,
    },
})
if err != nil {
    panic(err)
}
fmt.Println(added.ID) // "sesrsc_01ABC..."
```

What comes back is a session resource, meaning the attachment of the file to this session. Its ID has the prefix `sesrsc_` and is separate from `newFile.ID`. Any later detach of the corrected file will use `added.ID`.

Next, the outdated attachment is removed. The call receives `oldResource.ID`, the `sesrsc_` value from the earlier `Add`, and not the ID of the uploaded `q3.csv`:

```go
if _, err := client.Beta.Sessions.Resources.Delete(ctx, oldResource.ID, anthropic.BetaSessionResourceDeleteParams{
    SessionID: session.ID,
}); err != nil {
    panic(err)
}
```

Finally, the service logs what is attached now. `List` puts the entries in `Data`, each one with an `ID` and a `Type`:

```go
current, err := client.Beta.Sessions.Resources.List(ctx, session.ID, anthropic.BetaSessionResourceListParams{})
if err != nil {
    panic(err)
}
for _, r := range current.Data {
    fmt.Println(r.ID, r.Type)
}
```

Comparing the printed IDs with `added.ID` and `oldResource.ID` shows whether the swap went through.